Cortex, the Claude-powered interface in Netomi's ADX Studio, was built in response to a management problem that Netomi Founder and CEO Puneet Mehta described. Once a brand's digital experience can reason, he said, the way its teams manage it has to change. In his words, "They can't design every variation in advance, and they also can't give frontier AI unlimited discretion over a global brand." He gave these two limits as the reason Netomi built Cortex.